**What's the simplest way to keep agents on just three documentation sites when they browse? We run our own Claude Managed Agents server.**

Put those three domains in `web_tools.allowed_domains` (`CMA_WEB_TOOLS__ALLOWED_DOMAINS`). On a self-hosted Claude Managed Agents server, that allowlist names the only domains agents can read through the web tools, `web_search` and `web_fetch`. The opposite approach is the blocklist, `web_tools.blocked_domains` (`CMA_WEB_TOOLS__BLOCKED_DOMAINS`), which names domains that no agent can read through those tools. Choose one of the two settings, because they aren't meant to be set together. Neither has a default value. Be aware that adding either one changes the default of `web_tools.enabled` from `false` to `true`.